About 45 days without using Claude causes a scheduled task to need fresh approval before it signs in to a website with stored credentials. Logging out of all devices has the same effect, as does editing either the task or the login. These triggers apply to a saved login set to "Always allow" that you already approved for a scheduled task in the cloud browser. The saved logins beta is gradually reaching US users on Pro, Max, and Ultra plans.